**Q: Are auth codes 8 and 11 the same thing, a bad token?**

No, although a token can be involved in both. In the Zoom Meeting SDK for Windows, code 11 is `AUTHRET_JWTTOKENWRONG`: the JWT token used for SDK authentication is wrong, and the fix is to regenerate it with the correct app credentials.

Code 8 is `AUTHRET_OVERTIME`, a timeout. The troubleshooting guide in the partner-built Zoom plugin for Claude (written for SDK v6.7.2.26830) gives two different pieces of advice for it. Its authentication error table says to check the network and retry. Its "If You See X, Do Y" quick reference attributes the code to an expired JWT token and says to generate a fresh one.